Claude Academy is Anthropic's free learning site for Claude, hosted at academy.claude.com. It publishes four kinds of material: courses, lessons, tutorials, and use cases. The subjects include Claude itself, Claude Cowork, Claude Code, and the Claude Developer Platform, and Anthropic's description of the site notes that it covers more besides these four.